The Step 4 quality checks of the clinical-trial-protocol skill, in Anthropic's healthcare plugin (GitHub repository anthropics/healthcare), set exact subsection counts for two parts of the protocol. AE stands for adverse event and SAE for serious adverse event. The checklist items, to be verified before finalizing, read:

```
- [ ] Section 8 generated with ALL 9 AE/SAE subsections (8.3.1-8.3.9)
- [ ] Section 9 generated with ALL 10 statistical subsections (9.4.1-9.4.10)
```